**I'm new to Zoom's Meeting SDK on Mac and the API reference looks huge. I've got the Zoom plugin for Claude installed. Does it say which pages are good places to start?**

It does. The partner-built Zoom plugin, in the anthropics/knowledge-work-plugins repository, includes a file called the macOS Reference Map, and under the heading "Key API Entry Pages" it names seven ways into the Zoom Meeting SDK macOS API reference:

- `annotated.md`
- `classes.md`
- `files.md`
- `hierarchy.md`
- `functions*`
- `globals*`
- `pages.md`

Five entries are single files, while `functions*` and `globals*` are written with a wildcard and stand for groups of pages. The map's crawl captured 528 API reference pages in all. Zoom's online reference is linked at https://marketplacefront.zoom.us/sdk/meeting/macos/annotated.html.